Handling requests and verdicts correctly still leaves practical needs open for a team deploying Inference hooks in a Claude Enterprise organization. Retried deliveries must not be counted twice, which `webhook-id` solves. Denials in the Activity Feed should be traceable to the team's own records, which storing `reference_id` with each verdict solves. Real-time transcript capture without policing is optional and calls for an always-allow server. Blocked users need to learn what to change, and a `deny_reason` written for them covers that. These four decisions shape a production AI security server.